**What should the webhook handler do when our incident tool flips a ticket to closed? The responder got a higher Claude Enterprise cap and a spot in the responders group.**

It should reverse both changes. For the cap, use the Spend Limits API to restore the spend limit you recorded before the raise. If the member had no per-user override (a cap set for them individually) beforehand, remove the temporary one with `DELETE /v1/organizations/spend_limits/{spend_limit_id}`, which returns them to their inherited group, seat-tier or organization default, or to unlimited if none exists. For access, take the member out of the group with `DELETE /v1/organizations/rbac_groups/{rbac_group_id}/members/{user_id}`. Writing or deleting a spend limit requires an Enterprise Admin API key with the `write:spend_limits` scope.